**The launch-review skill: purpose and overall flow**

Anthropic's claude-for-legal repository on GitHub includes a plugin called product-legal, and one of its skills is launch-review. The skill runs a full legal review of a product launch against a team's own review framework and risk calibration. Its output is a category-by-category memo written in the team's house format. The stated goal is practical: a product manager who reads the memo knows exactly what has to happen before shipping.

The skill takes one argument, which can be a PRD (product requirements document) file, a Drive link or a tracker ticket ID:

```
/product-legal:launch-review PROJ-1234
```

It is intended for requests phrased like "review this launch", "legal review for [feature]", "can we ship this" or "what are the legal issues with [product]".

Before any analysis, the skill instructs Claude to load `~/.claude/plugins/config/claude-for-legal/product-legal/CLAUDE.md` and to stop if that file still contains placeholders. Four sections of the file matter: `## Review framework` lists the categories to check, `## Risk calibration` records what blocks a launch versus what is only FYI at this company, `## Launch review process` sets the output format, and `## Escalation` says when to route a matter up.

With the configuration in hand, Claude is told to collect the PRD and related documents, walk every framework category, and weigh each finding against the calibration table, explicitly flagging anything novel. It then writes the memo and, if a tracker is connected, posts a summary to the ticket.

Two handoffs close the process. Substantial marketing goes to the marketing-claims-review skill, and a finding that needs depth goes to the feature-risk-assessment skill.